# Reference: Active Claude Models and Their Earliest Retirement Dates

An active Claude model is fully supported and recommended for use. Each model below carries a tentative retirement date in the form "not sooner than," which marks the earliest expected retirement and is not a scheduled shutdown.

These dates cover Anthropic-operated platforms: the Claude API, Claude Platform on AWS, Claude Models on Google Cloud (Anthropic managed), and Microsoft Foundry. If one of them differs for a model, Anthropic's model deprecations page lists that date with the platform's name.

| Family | API model name | Not sooner than |
| --- | --- | --- |
| Fable | `claude-fable-5-2` | November 9, 2027 |
| Fable | `claude-fable-5-1` | September 1, 2027 |
| Fable | `claude-fable-5` | June 9, 2027 |
| Mythos | `claude-mythos-5-2` | November 9, 2027 |
| Mythos | `claude-mythos-5-1` | September 1, 2027 |
| Mythos | `claude-mythos-5` | June 9, 2027 |
| Opus | `claude-opus-5-6` | December 21, 2027 |
| Opus | `claude-opus-5-5` | September 22, 2027 |
| Opus | `claude-opus-5` | July 24, 2027 |
| Opus | `claude-opus-4-8` | May 28, 2027 |
| Opus | `claude-opus-4-7` | April 16, 2027 |
| Opus | `claude-opus-4-6` | February 5, 2027 |
| Sonnet | `claude-sonnet-5-6` | December 21, 2027 |
| Sonnet | `claude-sonnet-5-5` | September 28, 2027 |
| Sonnet | `claude-sonnet-5` | June 30, 2027 |
| Sonnet | `claude-sonnet-4-6` | February 17, 2027 |
| Haiku | `claude-haiku-5-5` | October 7, 2027 |
| Haiku | `claude-haiku-4-5-20251001` | October 15, 2026 |

Fable and Mythos models with matching version numbers share a date. The latest date, December 21, 2027, belongs to both `claude-opus-5-6` and `claude-sonnet-5-6`, while `claude-haiku-4-5-20251001` has the earliest.